Arjun, a product developer, wants to generate a link that leads people to his team's Zoom app. Searching the endpoint list, he finds two calls with almost the same description and worries that one is a typo.

Both are real. The Zoom plugin's Marketplace API reference, in Anthropic's `knowledge-work-plugins` repository, lists two deeplink endpoints in the Zoom Marketplace API:

```
POST /marketplace/apps/{appId}/deeplink   GenerateZoomAppDeeplink
POST /zoomapp/deeplink                    generateAppDeeplink
```

The first, summarized as "Generate Zoom App Deeplink", belongs to the App tag and names the app in its path. The second, summarized as "Generate an app deeplink", is the only operation under the separate Apps tag, and its path has no `{appId}` and does not begin with `/marketplace`. Arjun should check each operation's Zoom API Hub page for its exact scopes before implementing either one.